**Worked example: teaching a commit-message style with input/output pairs**

Output-patterns.md is a reference file of the skill-creator skill, part of the financial-analysis vertical plugin in Anthropic's repository anthropics/financial-services. It covers two ways for a skill to get consistent, high-quality output, the Template Pattern and the Examples Pattern. This walkthrough follows its illustration of the Examples Pattern, in which a skill contains input/output pairs because its output quality depends on seeing examples.

The sample instruction is headed "Commit message format" and begins, "Generate commit messages following these examples:". Two pairs come next.

In the first pair, the input is "Added user authentication with JWT tokens", and the output is:

```
feat(auth): implement JWT-based authentication

Add login endpoint and token validation middleware
```

For the second pair, the input is "Fixed bug where dates displayed incorrectly in reports", and the output is:

```
fix(reports): correct date formatting in timezone conversion

Use UTC timestamps consistently across report generation
```

Only after both pairs does the sample state its rule: "Follow this style: type(scope): brief description, then detailed explanation."

Each output can be read against that rule. The first has the type `feat` and the scope `auth`, while the second has the type `fix` and the scope `reports`. A brief description follows the colon in both, and the detailed explanation sits below a blank line.

The pairs also show things that the one-line rule leaves unsaid, such as how short the description is and how long the explanation runs. That fits the claim that the file makes about Claude generally, without citing a model version: examples convey the desired style and level of detail more clearly than descriptions do on their own.